The full files-and-batches lockdown is an IAM Deny with nine entries, all in the `aws-external-anthropic` namespace of Claude Platform on AWS. Four are file actions and five are batch actions. It suits a workspace that must never hold either kind of object. Like any Deny-only policy, it grants nothing without an accompanying Allow policy.

```json
{
  "Effect": "Deny",
  "Action": [
    "aws-external-anthropic:CreateFile",
    "aws-external-anthropic:GetFile",
    "aws-external-anthropic:ListFiles",
    "aws-external-anthropic:DeleteFile",
    "aws-external-anthropic:CreateBatchInference",
    "aws-external-anthropic:GetBatchInference",
    "aws-external-anthropic:ListBatchInferences",
    "aws-external-anthropic:CancelBatchInference",
    "aws-external-anthropic:DeleteBatchInference"
  ],
  "Resource": "arn:aws:aws-external-anthropic:us-west-2:123456789012:workspace/wrkspc_01AbCdEf23GhIj"
}
```